Because `timeout` in the Anthropic TypeScript SDK is applied to each attempt separately, it is not a deadline for the whole Claude API call. When an attempt runs past the limit, the SDK retries the request, and the default number of retries is two. Only if the last attempt times out too does the SDK throw `APIConnectionTimeoutError`. That class extends `APIConnectionError`, so a check for the parent class matches it. A call can therefore stay pending for several times the configured `timeout` before your code sees an error.